**Worked example: matching a research question to Clear Street's tools**

Suppose an investor uses the Clear Street plugin with Claude and wants to study a stock, then consider a hedge for it. The plugin's Claude marketplace listing says that Clear Street MCP, its name for the integration, can be used to research opportunities and to evaluate sophisticated trading opportunities and hedging strategies. It also names portfolio performance analysis and the assessment of risk scenarios as uses. The steps below pair parts of the investor's question with tools whose names fit them.

*Step 1: find the instrument.* An instrument here is the stock or option under study. The plugin has `search_instruments` and `screen_instruments` for finding candidates, along with `get_instruments` and `get_instrument_by_id` for looking them up.

*Step 2: read the financials.* The investor's questions about the business match `get_instrument_fundamentals` and the three statement tools: `get_instrument_income_statements`, `get_instrument_balance_sheets` and `get_instrument_cash_flow_statements`.

*Step 3: check analysts and events.* Analyst material is the subject of `get_instrument_analyst_reporting`. Events have two tools, `get_instrument_events` and `get_all_instrument_events`.

*Step 4: look at options.* If the hedge under consideration involves options, the relevant lookup tool is `get_option_contracts`.

These four steps touch twelve tools in total. Five belong to the group for finding and looking up instruments, counting `get_option_contracts`, and seven belong to the group for instrument financials and events.